A slide generated for a grocery chain's IT meeting counts passing Claude security items and titles the number "protections implemented". An administrator objects, since she knows that one passing item was never set up.

She is right about how Security posture in claude.ai rates controls, its term for recommended settings or practices. A person can record an attestation of Accepted risk (`accepted_risk`), stating that the control is not in place and that the organization accepts the risk. While that attestation is in effect on an automatic or manual control, the result counts as Passed.

A `passed` result read through the Compliance API therefore does not prove that the control is implemented. The developer who generates the slide should retitle the count as "passed" and report accepted risks as their own item.